**A two-day lag and no new keys**

Up to two days can pass before fresh activity appears in analytics for Claude Enterprise's unified Claude experience, the combined Chat and Cowork product, so a member's recent work may not be visible right away. Teams that call the Admin, Cost and Usage, Analytics, or Compliance APIs can continue with the keys they already hold. The dashboard for this activity is found at Analytics > Chat and Cowork unified.